A realm role is added for each of the MCP server's scopes in a Keycloak realm that accepts self-hosted Claude Managed Agents grants. The role holds no other role, and it stays out of the default roles and out of every group. The administrator assigns it on the **Scope** tab of the matching client scope. Without that assignment, the scope has no role and goes to every agent.